Among the connectors for Anthropic's Claude for Financial Advisors plugin, 55ip from J.P. Morgan Asset Management lets advisors evaluate the tax impact of moving a client's holdings into a new portfolio. MoneyGuide brings a household's net worth, probability of success and goals. Conquest Planning brings its Strategic Advice Manager planning engine. Wealth.com provides a structured view of each client's estate plan and full balance sheet. iCapital and CAIS cover alternative investments, supplying holdings and fund data.